**Continuous Claude reviews as a pull request changes**

A team that wants new issues caught while a GitHub pull request keeps changing can have Claude review each push to the branch. When a developer fixes something that was flagged earlier, Claude resolves that thread automatically. The trade-off is price, since no other trigger produces as many reviews or as high a cost. The setting is named "After every push" in Code Review for Claude Code, which Team and Enterprise organizations can use if zero data retention isn't enabled.